A backend developer building a real-estate listing tool already sends text prompts to Claude and now wants to include a house photo. She has the JPEG converted into a long text string, but she doesn't know where in the request that string belongs.

In the Claude API, it goes in an image block. The user message's `content` is a list of blocks, and one of them has `type` set to `image` with a `source` object describing the data. The Claude Cookbook image tutorial of March 3, 2024 shows this shape in Python for a JPEG, where `base64_string` holds the base64-encoded file:

```python
message_list = [
    {
        "role": "user",
        "content": [
            {
                "type": "image",
                "source": {"type": "base64", "media_type": "image/jpeg", "data": base64_string},
            },
            {"type": "text", "text": "Describe this image in two sentences."},
        ],
    }
]
```

The `source` carries three fields: `type` (`base64`), `media_type` (`image/jpeg` for this JPEG), and `data`, the encoded string.